The Models API can be queried from code for the limits and capabilities of Claude Sonnet 5.5 (`claude-sonnet-5-5` on the Claude API). It suits an application that needs this information while running, since the program can ask Claude Platform for the model's details directly instead of relying on values that a developer typed in by hand.